On the current tokenizer, which arrived with Claude Opus 4.7, 1M tokens holds roughly 555k words, or 2.5M Unicode characters. A tokenizer determines how text is counted in tokens. Claude models that predate this one fit more words into the same count, about 750k words per 1M tokens. For a smaller reference point, the 200K-token context window of Claude Haiku 4.5 amounts to roughly 150k words.